`JoinParam4WithoutLogin`, a struct in the Zoom Meeting SDK for Linux, includes token fields for the Zoom Access Key, the app privilege token and the on behalf token. The Linux reference in the partner-built Zoom plugin (`anthropics/knowledge-work-plugins`) declares them as follows, marking the app privilege token as the one for raw data:

```cpp
const zchar_t* userZAK;             // Zoom Access Key
const zchar_t* app_privilege_token; // App privilege token (for raw data)
const zchar_t* onBehalfToken;       // On behalf token
```